Seating charts for a concert hall live in a desktop box-office program, and a contractor is asked to let Claude rearrange them by looking at the screen and clicking. The hall's Claude access is Microsoft Foundry hosted on Azure. The contractor assumes that any model offered on Foundry will do.

The computer use tool supplies the screenshots and the mouse and keyboard control, but its model list depends on who hosts. On Microsoft Foundry (hosted on Azure), the Messages API offers it as available for seven models: Claude Opus 5.5, Opus 5, Opus 4.8, Sonnet 5.6, Sonnet 5.5, Sonnet 5 and Haiku 5.5. One model, Claude Haiku 4.5, has it in beta and needs the `computer-use-2025-01-24` beta header.

No Claude Fable or Claude Mythos model appears for the Azure-hosted option, and neither does Claude Opus 5.6. Microsoft Foundry (hosted on Anthropic) has a longer list that includes them.